**Why a new prompt line comes last**

Adding "please report progress" looks like the quickest cure for a silent Claude Fable 5.1 agent, but two other causes deserve a look beforehand. The application may never have requested the model's between-call notes, in which case they don't reach the screen. The existing prompt may also contain an instruction that tells the model to stay quiet while working. The recommended order is therefore delivery check, then removal of suppressing instructions, and only afterward a brief system prompt request for more progress updates.